`drawImage` can fail in the Zoom Apps SDK's camera mode. The Zoom plugin's troubleshooting guide gives the cause as "CEF not ready", meaning that the component it calls CEF is not yet ready when the call is made. The recommended fix is to add a retry with exponential backoff, where the wait grows longer after each failed attempt, and the guide refers developers to its camera-mode example.